Hooks in the Claude Agent SDK are the feature that made Bolt's long design system runs feasible for StackBlitz. Those runs average around 53 minutes, a different kind of task from a typical five-minute prototype build. With the stop hook in particular, the StackBlitz team can keep an agent running across a long workflow, pass feedback back in, and change the agent's trajectory mid-run.